"Never persisted" is the storage rule for the two preview events in Claude Managed Agents (beta), `event_start` and `event_delta`. The first announces an upcoming event and the second carries incremental assistant text. Both live only on the open SSE (Server-Sent Events) stream. `GET /v1/sessions/{id}/events` does not return them, and no thread's event history contains them. Code that processes listed history therefore needs no handling for either type.